**Do I have to give up streaming to get citations from Claude? I figured they'd only show up in a complete response.**

You can keep streaming. When you stream a Messages API response with citations enabled on your documents, the citations come through `content_block_delta` events, the events that carry incremental updates to a content block. Watch for deltas whose type is `citations_delta`. One such delta holds exactly one citation, and your handler should append it to the `citations` list of the `text` block currently being built. Append without overwriting, because each delta delivers a single addition and does not resend the list.